HTTP status alone does not tell a client which error the beta Claude Code Managed Settings API returned, because four of its five error codes share status 400. The `error_code` value separates them, and it also appears inside a typed `details` object:

- `cmek_feature_unsupported` (400): `BetaCMEKFeatureUnsupportedErrorDetails`
- `rbac_group_order_limit_exceeded` (400): `BetaRBACGroupOrderLimitExceededErrorDetails`
- `settings_document_limit_exceeded` (400): `BetaSettingsDocumentLimitExceededErrorDetails`
- `settings_history_limit_exceeded` (400): `BetaSettingsHistoryLimitExceededErrorDetails`
- `rbac_group_managed_settings_not_found` (404): `BetaRBACGroupManagedSettingsNotFoundErrorDetails`